Contractors using a renovation-estimate agent should see the final quote, with Claude's deliberation between price lookups tucked into a collapsible area. The developer has considered guessing which sentences are deliberation by matching keywords.

Model choice on Claude Platform removes the guesswork. Reasoning between tool calls always appears in thinking blocks on these models:

- Claude Opus 5.6, Opus 5.5, Opus 5, Opus 4.8, and Opus 4.7
- Claude Sonnet 5.6 and Sonnet 5.5
- Claude Fable 5.2, Fable 5.1, and Fable 5
- Claude Mythos 5.2, Mythos 5.1, Mythos 5, and Mythos Preview

With Claude Sonnet 5.6, for example, the agent can route content by block type. The guarantee concerns where reasoning is placed and not how often it occurs, because a request that only processes tool results can still skip thinking.